A Claude Managed Agents session can't exist without a model. For that reason, the usual rule that `null` clears a field in a per-session override (`type: "agent_with_overrides"`) never extends to `model`, although it does work for a field such as `system`. Attempting to null the model in this beta API fails with HTTP status 400, and the error is named `agent_model_required`.